**Q: If Claude writes my lab update and something in it is off, that's on the AI, right? I spent thirty seconds generating it.**

No, it is on you. Lesson 20 of Claude Academy's AI Fluency for Scientists course (beta) covers this under the title "Write with AI, and stay accountable for what you send," and takes 7 minutes. It teaches that AI can help you communicate, but you are still responsible for anything you send. The thirty seconds matter as well. The lesson says you should not expect someone to put more time into reading something than you put into writing it.